The Claude sidebar loads in a Google Doc, you send a message, and nothing follows. In the beta Claude for Google Workspace extension, this can mean the sidebar is unable to talk to the document. On Chrome, Edge, or Safari, the fix is reloading the file and opening Claude again. On any other browser, move to one of those three, since the cause can be strict tracking protection or Firefox.